`unmapped` keeps whatever the Open Cybersecurity Schema Framework (OCSF) 1.6.0 mapping has no attribute for. When your pipeline converts an Anthropic Compliance API Security posture activity, each such field goes there under its Activity Feed name, and this includes fields that the handler does not recognize. A separate rule covers missing data: for an activity field that is absent or `null`, the event omits the OCSF attribute.